**Can I wait for an event to know an attestation ended?**

*My plan is to reopen a ticket whenever a Security posture attestation ends, triggered purely by `lapsed` events in the Compliance API Activity Feed. Does that cover everything, including end dates?*

It leaves three gaps. An attestation of a manual control never gets a `lapsed` activity, the action that `org_security_control_attestation_updated` uses for an automatic ending. Beyond that, not every change that could end an attestation produces a `lapsed` activity. End dates are also unreliable as triggers: some arrive without any activity, so you should not wait for one. The `review_date` field gives the UTC day an attestation is due to end, when it has an end date, so you can schedule your ticket from that value instead.